A team that keeps agent instructions next to its code can give them to a Claude Managed Agents agent without uploading anything and without editing the agent's `skills` array. The skills go in the repository's root `.claude/skills` directory. When a cloud-sandbox session begins with that repository mounted, a scan picks them up and offers each one to the agent. The mount that triggers this scan is the session's `github_repository` resource. Managed Agents is in beta.